The `agent` argument of `client.beta.sessions.create()` takes the coordinator's ID when starting a multiagent session in Claude Managed Agents (beta), just as it takes any other agent's ID. The coordinator is the agent that delegates to others, and its roster of subagents is resolved from its own stored config, so the call carries nothing about the roster. If the coordinator has dynamic workflows on, add a budget, whose amount is in cents. In Python, with `orchestrator` as the coordinator and `env` as the environment:

```python
session = client.beta.sessions.create(
    agent=orchestrator.id, environment_id=env.id, async_tools={"type": "enabled"},
    budget={"type": "limit", "max_list_cost": {"amount": "2500", "currency": "USD"}},
)
```